**Typewriter-style output from Claude in a PHP command-line script**

*Question:* Hobby project here! I'd love Claude's words to show up in my terminal while it is still writing. I already have `$stream` from `$client->messages->createStream(...)` in the Anthropic PHP SDK. Which of those events carry the words?

*Answer:* Look for events of class `RawContentBlockDeltaEvent` whose `delta` is a `TextDelta`. A delta is one increment of content, and a text delta keeps its characters in `->text`. Import both classes from `Anthropic\Messages` and test for both:

```php
use Anthropic\Messages\RawContentBlockDeltaEvent;
use Anthropic\Messages\TextDelta;

foreach ($stream as $event) {
    if ($event instanceof RawContentBlockDeltaEvent && $event->delta instanceof TextDelta) {
        echo $event->delta->text;
    }
}
```

Those two classes apply to `$client->messages`. A stream from `->beta->messages` uses the `Beta`-prefixed classes in `Anthropic\Beta\Messages` instead.